**Revoke an unused certificate: when it applies to a tunnel**

"Revoke an unused certificate" is the Claude Enterprise MCP tunnel procedure for a certificate authority (CA) that is listed on the tunnel's page and that nobody can account for. You follow it with an Owner. Its first job is to rule out an innocent cause, namely an old CA that one of the installs still serves. When that check fails to explain the CA, a second procedure is also required: responding to a compromised MCP tunnel. That holds even if the Owner has revoked the CA.